**Q: Deleted `ANTHROPIC_API_KEY` during our Claude API federation cutover. `ANTHROPIC_AUTH_TOKEN` is still exported, but that one's harmless, right?**

It isn't. The Anthropic SDK gives `ANTHROPIC_AUTH_TOKEN` the same rank as `ANTHROPIC_API_KEY`: second in its credential order, behind only a constructor argument. The Workload Identity Federation (WIF) variables, which let the SDK trade your identity provider's JWT for a short-lived Anthropic token, rank fourth. Because the first source that yields a credential wins, either of the two variables overrides federation entirely, however complete your WIF configuration is.

Remove both as part of the migration:

```bash
unset ANTHROPIC_API_KEY
unset ANTHROPIC_AUTH_TOKEN
```

Unset them rather than assigning empty strings, since a blank variable can still occupy its place in the order.